Priya, a technical writer, sits in both the documentation group and the support group at her company. She needs the wiki tools that writers use and the ticket tools that support agents use, and her administrator is considering a third, combined group just for her.

No extra group is needed in the Enterprise Admin Console for Claude Desktop 3P. When a user has several permission policies, which are per-group settings, she gets every managed MCP server that any of them selects. Managed MCP servers come from the organization-wide list, which a policy can narrow but can't add to.

Suppose the first policy turns Code off and selects the wiki server, while the second sets a token limit and selects the tickets server. Priya, as a member of both groups, has Code off, the token limit, and both servers.